**How do I give one workspace a different rate limit than the rest of my org through the Claude API?**

Call the Set Workspace Rate Limits endpoint, which is part of the beta organization API:

```
POST /v1/organizations/workspaces/{workspace_id}/rate_limits/{rate_limit_id}
```

Each call sets or clears rate-limit overrides for one rate-limit group in one workspace. An override is a workspace-specific value for a particular limiter type, such as input tokens per minute. You name the workspace and the organization's rate-limit entry in the URL, then list the limits to set or clear in the request body. Because a call targets a single group, changing overrides for several groups takes a separate request for each.